**Someone on my team said tools can replace prefill. How? I thought tools were for calling external services.**

They also help shape what Claude produces and knows. Prefill, meaning a partial last assistant message for Claude to continue, returns a 400 error on Claude 4.6 and later models and Claude Mythos Preview, and tools cover three of its old uses. For classification, define a tool with an enum field that lists your valid labels. For unwanted introductory text, tool calling is one way to avoid it. For refreshing context in a more complex agentic system, put the context in tools, then expose them or encourage their use based on a heuristic such as the number of turns. Structured outputs is an alternative for the classification and preamble cases.